For a museum guide app, Claude reasons about a visitor's question, calls a collection-lookup tool, and then answers. The developer marks the lookup's output for reuse and assumes that the answer Claude writes next is stored along with it.

Prompt caching on the Claude API stores a request's content, not its response. In this trace, `cache=True` shows where the cache breakpoint sits:

```text
Request 2:
User: ["Who painted the mural in room 4?"],
Assistant: [thinking_block_1] + [tool_use block 1],
User: [tool_result_1, cache=True]
Response: [thinking_block_2] + [text block 2]
```

With the breakpoint on the first tool result, the cache entry includes four things: the visitor's original message, `thinking_block_1` (Claude's first reasoning), the `tool_use` block that called the lookup, and `tool_result_1`. The reply's `thinking_block_2` and `text block 2` are generated output and are not part of this entry.